**Q: I assumed the list of allowed inference regions on a Claude API Workspace always has to be an array. A teammate wrote a plain string there. Is that a bug?**

It isn't a bug if the string is `"unrestricted"`. In Create Workspace (`POST /v1/organizations/workspaces`, beta organization API), `data_residency.allowed_inference_geos` sets the permitted inference geos and takes one of two forms. The string `"unrestricted"` allows all geos and is the default when you omit the field. The other form is a list of specific geos, drawn from `"global"` and `"us"`.

```json
{
  "name": "Research",
  "data_residency": {
    "allowed_inference_geos": ["global", "us"]
  }
}
```

With a list, the Workspace's `default_inference_geo` has to be one of the listed values.